# How to Regenerate a Zoom Meeting SDK JWT in Node.js

A Zoom Meeting SDK app on Windows authenticates with a JWT (JSON Web Token), and the result arrives through `onAuthenticationReturn()`. According to the Zoom plugin's troubleshooting checklist in Anthropic's knowledge-work-plugins repository, code 0 (`AUTHRET_SUCCESS`) means success, and two codes call for a new token. Code 2, `AUTHRET_JWTTOKENWRONG`, signals an invalid format or signature, so the app credentials should be verified as well. Code 3, `AUTHRET_OVERTIME`, signals an expired token that needs a fresh timestamp. Code 1, `AUTHRET_KEYORSECRETEMPTY`, means that the token or app secret is empty, and the remedy is to check that the token string has a value.

The plugin's example uses the `jsonwebtoken` package:

```javascript
const jwt = require('jsonwebtoken');
const token = jwt.sign(
  { 
    appKey: 'YOUR_SDK_KEY',
    iat: Math.floor(Date.now() / 1000),
    exp: Math.floor(Date.now() / 1000) + 7200,  // 2 hours
    tokenExp: Math.floor(Date.now() / 1000) + 7200
  },
  'YOUR_SDK_SECRET'
);
```

The payload holds the SDK key in `appKey` and the current Unix time in seconds in `iat`. Both `exp` and `tokenExp` are 7200 seconds, or 2 hours, later. The SDK secret is the second argument to `jwt.sign()` and signs the token.

Should authentication still return an error, work through the checklist's remaining items. Confirm that the token has three dot-separated parts, that it was generated within the last hour, and that the SDK Key and Secret match the ones used to create it. Check the system clock, because JWT validation is time-sensitive, and look for a firewall blocking `*.zoom.us` or `*.zoomgov.com`.